**Q: Is the Runway Dev plugin for Claude aimed at people who build software? I assumed so from the name, but I want to check before I point our engineers at it.**

Yes, that is its stated audience. The Runway Dev listing in the Claude marketplace says the plugin is for "developers integrating generative media into apps, products, tools and pipelines." Generative media here means video, images and audio produced through Runway's API, using models from Runway and other providers.

What the plugin offers fits that audience. It gives a coding agent integration guidance and account-management tools, while the media generation itself runs through the Runway API inside the application your engineers are building. They will need a Runway Dev account to access project resources.